While reading her debug log, a mobile developer finds a warning that Claude Code dropped an export variable she had set. She wonders whether the tool has begun gathering more about her sessions, or has quit gathering anything.

Neither conclusion follows from the warning. On Claude Code v2.1.217 or later, an `OTEL_EXPORTER_OTLP_*` variable in her organization's managed settings causes conflicting developer-set variables to be removed at startup. The effect is on delivery: the removal changes where OpenTelemetry data is sent, and it doesn't change what Claude Code collects.

Suppose she had pointed `OTEL_EXPORTER_OTLP_METRICS_ENDPOINT` at a local collector and the administrator set `OTEL_EXPORTER_OTLP_ENDPOINT`. Her variable is removed, and the same metrics go to the administrator's address. For sessions that export to the Enterprise Admin Console's collector, this removal behavior isn't the relevant rule.